**How do I switch off hooks in Claude Code? If I set it in my own settings, is that final?**

Add this to your settings file:

```json
{
  "disableAllHooks": true
}
```

It isn't always final, for two reasons. First, Claude Code reads the value that is left after settings precedence applies, so a project's settings file can override the value in yours.

Second, managed settings, the admin-controlled configuration that applies across an organization, are treated separately. Hooks configured in managed settings still run unless `disableAllHooks` is also set in the managed settings themselves. If hooks keep firing after you add the setting, check those two causes: a project file that overrides your value, or hooks that come from managed settings.